# `action` and `match` in a Create Bundle Domain request

`action` and `match` are the two body parameters of Create Bundle Domain, the beta Claude API endpoint that adds a network rule to a Claude Tag Bundle. `match` selects the covered requests through `hosts` and the optional `methods`, `path_patterns` and `ports`. `action` decides their fate: `{"type": "allow"}` lets them through, and `{"type": "block"}` refuses them.

```json
{
  "action": {"type": "block"},
  "match": {"hosts": ["example.com"]}
}
```

This body refuses requests to `example.com`, although a Bundle attached closer to the channel can override the block.